**Q: We run Playwright in CI, and half the team uses Cursor while the rest use Claude Code. Am I right that TestDino Plugins is aimed at a team like ours?**

Yes. TestDino describes the audience for TestDino Plugins as teams running Playwright, or other automated suites, who want three kinds of data reachable from an AI agent: CI results, flaky-test history and manual test assets. The agents it names as examples are Claude Code, Cursor and Codex, so both halves of your team are covered. The stated aim is to reach that data "without leaving the editor." The connection runs through the TestDino MCP server, which lets an agent work with TestDino test data from natural-language requests.